**Q: I want to get live audio and transcripts out of Zoom meetings into my own code. Does the Zoom plugin for Claude suggest a quick starting point?**

Yes. The partner-built Zoom plugin in the anthropics/knowledge-work-plugins GitHub repository has an RTMS skill, and that skill includes an SDK Quickstart at `partner-built/zoom-plugin/skills/rtms/examples/sdk-quickstart.md`. The quickstart presents the official `@zoom/rtms` SDK as the fastest way to receive Zoom RTMS media. In its examples, that media covers audio, video, transcripts, chat messages and screen share from meetings, webinars and Video SDK sessions. The plugin itself is a Claude plugin for planning, building and debugging Zoom integrations, and this quickstart is its worked example for the SDK route.